**Tasks that benefit from reasoning first**

Debugging code, analyzing regulations, solving math or multi-step logic problems, and weighing one option against another all benefit when Claude reasons before it replies. Any question built around a trade-off belongs in the same group. The Claude Platform feature suited to these tasks is extended thinking, which has Claude generate a chain of thought ahead of its answer and which Claude Opus 5 provides in adaptive form.